To stop a Pro, Max, or Ultra plan that was purchased on claude.ai or through Claude Desktop (Mac, Windows, or Linux), start from a logged-in browser session or the open desktop app. The initials or name shown in the lower left corner open a menu that contains "Settings". From there, the Billing page, also reachable at claude.ai/settings/billing, holds the "Cancel" button that ends the subscription.